**Will Claude Code's auto mode wipe my uncommitted work?**

*I'm nervous about auto mode. What stops it running `git reset --hard` or tearing down my infrastructure?*

Claude Code 2.1.183 (June 19, 2026) added blocks to auto mode for those cases:

- `git reset --hard`, `git checkout -- .`, `git clean -fd` and `git stash drop` were blocked when you hadn't asked to discard local work.
- `git commit --amend` was blocked when the agent hadn't made that commit during the current session.
- `terraform destroy`, `pulumi destroy` and `cdk destroy` were blocked unless you had asked for the specific stack.

The blocks are conditional. Asking Claude to throw away local changes, or asking for a particular stack to be destroyed, removes the reason for the matching block.